An internal-tools developer at a logistics firm shows attached memory stores in a session viewer. Two things look like bugs: an older session displays a store name that differs from the store's current one, and his null check never catches stores lacking a description.

Both are expected in Claude Managed Agents on Amazon Bedrock (beta). For a `memory_store` entry in a session's `resources`, `name` and `description` are copied from the memory store when the session is created through `POST /anthropic/v1/sessions`. They show the values from that moment. When the store has no description, `description` is an empty string rather than null.

With the entry parsed into a Python dictionary:

```python
label = resource["description"] or "(no description)"
```

To match entries to a store, he uses `memory_store_id` instead of `name`.